A developer building support chat for a home-appliance brand has five Python strings in `config.py`: company background, two product blocks, sample chats and conduct rules. He needs a single prompt for Claude and is unsure how to order the parts.

Anthropic's customer support guide for Claude assembles its Acme Insurance prompt with one join, using a space as the separator:

```python
TASK_SPECIFIC_INSTRUCTIONS = " ".join(
    [
        STATIC_GREETINGS_AND_GENERAL,
        STATIC_CAR_INSURANCE,
        STATIC_ELECTRIC_CAR_INSURANCE,
        EXAMPLES,
        ADDITIONAL_GUARDRAILS,
    ]
)
```

Static context, the fixed company and product information, comes first. Sample interactions follow, and the guardrails, a list of dos and don'ts, come last. The appliance developer can substitute his washer and refrigerator blocks for the two insurance constants and keep that order. Each section remains its own constant, which makes individual parts quick to adjust while debugging, and the join produces the one string used as the prompt.